After a rebrand, a furniture maker's intranet developer is building cards for each collection of Claude plugins: a title, a badge for who owns it, and an icon for where its content comes from. The mockup also has a pencil icon for renaming.

The data comes from the marketplace object in the Plugins API, available to Claude Enterprise organizations with an Enterprise Admin API key and `read:plugins`. The relevant fields look like this:

```json
{
  "type": "plugin_marketplace",
  "id": "marketplace_01VbNcMxZaSdFgHjKlQwErTy",
  "name": "engineering-tools",
  "owner": { "type": "organization" },
  "source": "github"
}
```

The `id` starts with `marketplace_`. The `name` is fixed for the marketplace's lifetime, so the pencil icon has to be dropped. The `owner` has the same shape as on a plugin, which lets one badge component serve both. The `source` needs four icons, for `manual`, `github`, `gitlab` and `public_git`.